Priya maintains a skill that turns her logistics company's shipment spreadsheets into charts. The outputs look better with the skill loaded, but her manager asks whether the improvement is expensive, and she has no numbers to show.

The evaluation workflow for Agent Skills answers this with timing data. An eval runs each test prompt twice, once with the skill and once without it as a baseline. When each run completes, Priya records its token count and duration in a `timing.json` file inside that run's `with_skill/` or `without_skill/` directory:

```json
{
  "total_tokens": 84852,
  "duration_ms": 23332
}
```

Comparing the two files tells her how much time and how many tokens the skill costs relative to the baseline. A skill that dramatically improves quality while tripling token usage is a different trade-off from one that is both better and cheaper.